**Q: My understanding is that the NCR skill in Claude for Manufacturing doesn't wait for a root cause before it plans containment. Have I got that right?**

Yes. The scope-and-containment reference of the `ncr-writeup` skill, the part of Anthropic's Claude for Manufacturing plugin that writes nonconformance reports (NCRs), says containment happens "before anyone knows the root cause." Containment here means finding the suspect parts and holding, quarantining or intercepting them. Its purpose is to stop the damage, or in the reference's words "to stop the bleeding, not to explain it." The reference goes further and says that a containment plan that waits on a diagnosis is not containment. What containment does need first is the scope, the number of parts that are suspect.